# Questions a team lead asks about Claude Code Projects

**What is the feature, and who has it?**
A project is one conversation in which Claude coordinates a stream of related work and starts a thread for each task. Projects are in public beta on five plans: Pro, Max, Ultra, Team, and Enterprise. The **Projects** item is in the claude.ai/code sidebar or the Code tab of the desktop app, with the **More** menu and the **Your library** tabs as places to check when it isn't visible.

**An engineer on our Team plan sees "Project coordinator is off for your organization." Who fixes that?**
An Owner does, by turning Projects on. On Team and Enterprise plans, the same request covers the message "Projects aren't available to you right now" and a **Projects** item that doesn't appear at all.

**That engineer is on a custom role. Does it matter?**
Yes. Someone on a custom role should ask the Owner to check the permissions that the role needs.

**A colleague can't find Projects on a personal Max plan. Is the cause the same?**
No. On Pro, Max, and Ultra, a missing **Projects** item can mean that Anthropic hasn't turned Projects on for that account.

**We want several people to hand Claude work and steer it together in a Slack channel. Is a project right for that?**
Claude Tag fits that case better than a project.

**Does a project cost more of our plan?**
A project uses your plan faster than a single session does.